**Quick check before I talk to finance: with linked billing in Tessera AI, can our existing Anthropic commitment cover the Claude usage?**

It can. With linked billing (beta) in Tessera AI, Anthropic bills you for the Claude usage there, and you can pay with an existing Anthropic commitment or pay as you go. Two caveats apply. Some credits can't be used with linked billing. Also, any subscription that Tessera AI charges is billed separately from the Claude usage that Anthropic bills. Linking is available when Anthropic bills your Claude Platform organization directly, in which case you link that organization in Tessera AI.